**Q: A colleague told me Caffeine advertises that its apps can't be switched off the way something on a regular cloud account can. Is that really what it says?**

Yes, your colleague has it right. Caffeine's listing in the Claude marketplace states that, unlike on a normal cloud account, apps built with Caffeine "can't be taken down or shut off." It also says they are "built to be immune to infrastructure hacks and traditional cyber attacks." Both are Caffeine's own claims, made about apps it deploys onto the Internet Computer (ICP), which the listing describes as a sovereign, serverless cloud under the user's control.